**Q: Where do display size and display number go in the new Claude computer use toolset? I can't find a spot for them.**

Nowhere. `computer_toolset_20260801` rejects `display_width_px`, `display_height_px` and `display_number`, along with `name` and `enable_zoom`. Delete all five. An earlier entry, sent with the `computer-use-2025-11-24` beta header, looked like this:

```json
{
  "type": "computer_20251124",
  "name": "computer",
  "display_width_px": 1024,
  "display_height_px": 768,
  "display_number": 1
}
```

The entry with matching behavior, sent without a beta header, is:

```json
{
  "type": "computer_toolset_20260801",
  "configs": {
    "zoom": { "enabled": false }
  }
}
```

The `configs` object is there only because the old entry never set `enable_zoom`, which meant zoom was off. Leave `configs` out and the toolset's default applies, which lets Claude zoom. Since the toolset takes no display dimensions, resizing screenshots and scaling coordinates happen in your own code.